**Pointing `claude plugin eval` at a different directory**

A Claude Code plugin author who keeps evals in a folder such as `quality/evals` can name that folder in the manifest, with or without a leading `./`. It has to sit below the plugin root, and listing several folders in an array has no added effect, since entries after the first go unused. The check on this value happens at the time `claude plugin eval` runs, not under the rules that govern component paths such as `commands`. The key for this in `plugin.json` is `experimental.evals`.